A language tutor is making a short multi-part video with a generated presenter to advertise her lessons. She worries that if the prompt says nothing about movement, the presenter will look like a frozen photograph.

According to the first-frame reference in the QuickDesign skill (anthropics/claude-plugins-community repository), that movement arrives unrequested. Seedance R2V, the reference-to-video mode of the Seedance model, adds natural micro-motion by itself: subject breathing, slight head turns, hand gestures and ambient parallax. Since the model supplies this and handles explicit camera direction unreliably, the reference reduces prompt design to one decision. In its words, "**pick the starting frame per segment**, let Seedance handle the rest." The tutor chooses an opening composition for each segment, such as "Medium shot framing chest-up", and adds no camera-motion instructions to keep the shot alive.